When Claude's host sends `tools/call` to a hosted server, the result can come back with a widget reference. The host then issues `resources/read` to obtain the widget's HTML/JS template, displays it in an iframe sandbox, and passes messages between Claude and the widget. A hosted streamable-HTTP server working this way is a remote MCP app, which the `build-mcp-app` skill in Anthropic's `mcp-server-dev` plugin identifies as the most common deployment shape.